**`RTMSClient` reconnection**

`RTMSClient` is the example class that the Zoom plugin, in Anthropic's knowledge-work-plugins repository, uses to show reconnection for Zoom RTMS (Realtime Media Streams). When the WebSocket fires `close`, it reconnects with exponential backoff, for a maximum of 5 attempts. When the socket fires `open`, it resets the attempt counter to 0 and authenticates again.

```javascript
class RTMSClient {
  constructor(config) {
    this.config = config;
    this.reconnectAttempts = 0;
    this.maxReconnectAttempts = 5;
  }
  
  connect() {
    this.ws = new WebSocket(this.config.url);
    
    this.ws.on('close', () => {
      if (this.reconnectAttempts < this.maxReconnectAttempts) {
        const delay = Math.pow(2, this.reconnectAttempts) * 1000;
        setTimeout(() => this.connect(), delay);
        this.reconnectAttempts++;
      }
    });
    
    this.ws.on('open', () => {
      this.reconnectAttempts = 0;
      this.authenticate();
    });
  }
}
```